**Q: If I build my policy purely from the "IAM actions for Claude Platform on AWS" page, is that enough for Enterprise Frontier Safeguards?**

Possibly not. Setting up Enterprise Frontier Safeguards (EFS, in beta) takes ten `aws-external-anthropic` actions that the page might not list. A custom policy must allow them anyway, on `Resource: "*"`: `RegisterAccountExternalStorage`, `ActivateAccountExternalStorage`, `GetAccountExternalStorage`, `ListAccountExternalStorages`, `UpdateAccountExternalStorage`, `DeregisterAccountExternalStorage`, `GetAccountPrograms`, `GetAccountWorkspacePolicy`, `UpdateAccountWorkspacePolicy` and `UpdateComplianceSettings`.

The page does list the other actions that you need to add cloud resources and turn on EFS for a workspace: `AssumeConsole`, `CreateWorkspace`, `ListWorkspaces`, `GetWorkspace`, `UpdateWorkspace`, `RegisterKey`, `ListKeys` and `GetKey`. Your policy also has to grant `sts:GetWebIdentityToken` and `sts:TagGetWebIdentityToken`.